**Q: A while back, Claude Code on Bedrock showed me a fallback notice even though I'd passed an exact Opus version with `--model`. Is that still how it works?**

That was the behavior before Claude Code v2.1.211, when the startup check ran and could show a notice even if a session model was explicitly configured.

From v2.1.211, on Amazon Bedrock and Google Cloud's Agent Platform, starting the session on a specific Sonnet or Opus version pins that version as the session's default for the matching alias. The startup check then skips the built-in default that your version replaces, and it shows no fallback notice. You can name the version with `--model`, `ANTHROPIC_MODEL` or the `model` setting, for example:

```bash
claude --model 'us.anthropic.claude-opus-4-8'
```